Whether a browser or WebView is ready for Zoom Virtual Agent depends on a few checks. A blocker or proxy must not strip `zcc-sdk.js`, and the Content Security Policy (CSP) has to allow four things: the Zoom SDK script, websocket, media and wasm execution. A WebView also needs JavaScript turned on. The partner-built Zoom plugin in Anthropic's anthropics/knowledge-work-plugins repository groups these under "Browser or WebView Readiness" in its Virtual Agent 5-Minute Runbook.